Posting to Slack, working in GitHub or updating Linear all take a Claude Managed Agents agent into a third-party service. A developer planning such a job should expect to supply a credential for each service during session setup, a Linear API token at kickoff being one example. Listing these credentials while the agent is still being designed keeps the auth step free of surprises. The suggested connection for every service of this kind is an MCP server.